A morning brief reports no open work orders and the business owner believes it, although the connector feeding the brief has stopped working and said nothing. Output of this kind is confidently wrong, because the owner gets no signal that anything broke. Anthropic names this problem silent failure and lists it in gotchas.md, the reference file of failure modes for the build-connector skill in its Small Business plugin.